**If I forget to allow my MCP server's host, will the tool calls just fail quietly mid-run?**

You find out earlier than that. In Claude Managed Agents (beta), when the agent declares an MCP server whose host is absent from a `limited` environment's `allowed_hosts` and `allow_mcp_servers` is `false` (the default), creating the session fails with a 400 error. In Python, this is the call that errors:

```python
session = client.beta.sessions.create(
    agent=agent.id,
    environment_id=environment.id,
)
```

Either fix works. Add the server's bare hostname, such as `mcp.example.com`, to `allowed_hosts`, or set `allow_mcp_servers` to `true`, which allows outbound access to the MCP server endpoints configured on the agent.